**When did Claude Sonnet 5 show up in Claude Code, and what was announced about its context and price?**

Claude Code 2.1.197, released June 30, 2026, introduced Claude Sonnet 5 and made it the default model in Claude Code. It was announced with a native 1M-token context window and promotional pricing of $2/$10 per Mtok (million tokens) through August 31. That price was a time-limited promotion, so don't read it as a permanent rate.

Access required updating to version 2.1.197, and `claude --version` shows what you have installed. Defaults later diverged by platform: version 2.1.207 (July 11, 2026) changed Bedrock, Vertex and Claude Platform on AWS to default to Claude Opus 4.8.